**Q: Lots of inbound NDAs. Fastest way to have Claude sort which ones need a lawyer?**

Add Claude's Legal plugin and run its `/triage-nda` skill. A skill teaches Claude to do one task, and once the plugin is added you can call this one in any chat by typing its name:

```
/triage-nda
```

It rapidly triages an incoming NDA and classifies it into one of three levels:

- **GREEN:** likely standard.
- **YELLOW:** counsel review.
- **RED:** full legal review.

The skill sorts an NDA by how much review it needs. GREEN means likely standard, and the decision on any agreement still belongs to a lawyer.